Should a self-managed Kubernetes Secret be reused after its connect token leaks? For a Claude Enterprise MCP tunnel on Helm where you store the token yourself, the answer is no: you move to a new Secret. Write down the old Secret's name first, create the new one, point your values at it, and apply the change. Because the leaked token lives in the old Secret, both restoring its name and rolling back to a revision that references it are ruled out. The Helm value that you read and then change is `tunnel.connectTokenSecret`.